**Q: I'd love each Bedrock agent session to get its own S3 folder, but I don't know the session ID until after I've created it. Chicken and egg! Is there a trick?**

Yes, the template variable `{session_id}`. In the beta Claude Managed Agents Create Session request on Amazon Bedrock, put those characters in `s3_uri` exactly as written. The service replaces them with the session's ID when the session is created.

For an `s3_mount` resource, a folder name can be the variable:

```json
"s3_uri": "s3://example-bucket/runs/{session_id}/"
```

For an `s3_object` resource, any name after the bucket can be `{session_id}`, as long as that name is exactly the variable with no other text. So `s3://example-bucket/{session_id}/input.csv` fits, while a folder name like `run-{session_id}` does not.